Priya, a platform engineer, manages her company's Anthropic organization as code. A colleague has sent her the ID of an existing access role, and she wants her Terraform configuration to look up that role's details.

The Anthropic Terraform provider, which is in public beta, covers this with the `anthropic_beta_rbac_role` data source. A data source is Terraform's way of reading information about something that already exists, and this one reads a single RBAC (role-based access control) Role. It has one required argument: `rbac_role_id`, a String holding the ID of the RBAC Role. Everything else in its schema is read-only, so the ID is all Priya supplies:

```hcl
variable "role_id" {
  type = string
}

data "anthropic_beta_rbac_role" "lookup" {
  rbac_role_id = var.role_id
}
```

Because the provider is beta pre-release software, breaking changes may later require updates to her configuration.